The internal dashboard that Wei Ling built shows a weekly Claude bill a hundred times larger than expected. She printed the number from the Claude API's Get Cost By Dimension endpoint (`GET /v1/organizations/analytics/cost`, in beta, requiring `anthropic-beta: analytics-usage-cost-2026-08-24`) with a dollar sign in front of it.

The values are not dollars. In each row, `cost.amount` and `cost.list_amount` are strings in fractional cents (minor units). `amount` is post-discount and pre-credit, while `list_amount` is the list price before discounts. `currency` is currently always `"USD"`. A value of `"12345.5"` therefore means $123.455. Her fix in Python parses the strings and divides by 100:

```python
from decimal import Decimal

for row in response["data"]:
    spent = Decimal(row["cost"]["amount"]) / 100
    list_price = Decimal(row["cost"]["list_amount"]) / 100
```

Since `amount` is pre-credit, credits have not been subtracted from the figure she displays.